**We use a version control system that isn't git. I figured that rules out isolated edits for background sessions. True?**

No. Configure a `WorktreeCreate` hook, and Claude isolates the edits of Claude Code background sessions the same way it does for git, where each session is moved into its own worktree before changing files. Without that hook, sessions in a non-git directory write to the working directory directly and aren't separated from one another.

One failure case matters. If the hook fails in a directory that isn't a git repository, Claude skips isolation for that directory and edits the working directory in place. A broken hook therefore leaves parallel sessions writing to the same location, so make sure it works before you dispatch sessions that edit the same files.